**Am I right that the Etsy bulk-edit plugin for Claude can either shift prices by a percentage or put everything at one price?**

That's correct. In the Bulk Edit Listings for Etsy plugin, the bulk-edit-prices skill changes prices on many Etsy listings at once in either of those two ways: by percentage, or to one fixed price. It is meant for a seller who wants to raise, lower or set prices for several listings. The skill presents a before and after table, and the change goes through an approval step.